**Q: Strange bug after moving to the Claude API Go SDK v2: I copy a message, edit the copy's content, and my stored history changes too. Go structs copy by value, don't they?**

They do, but in v2 (API version `2026-10-21`) what `MessageParam` holds is a pointer. It is a union whose `OfUser` field is a `*UserMessageParam`, with `OfAssistant` and `OfSystem` pointing to their own types. A copy of a `MessageParam` therefore refers to the very same message as the original, and assigning to `duplicate.OfUser.Content` alters both.

In v1, `MessageParam` had `Content` as a direct field, so assigning `duplicate.Content` left the original alone. For an independent user message in v2, build a new one:

```go
anthropic.MessageParam{OfUser: &anthropic.UserMessageParam{
	Content: blocks,
}}
```